Programmatic tool calling is a Claude Platform feature that lets Claude write code that calls your tools from inside the code execution container, so each tool call does not need its own round trip through the model. It is used through the Messages API. Availability is limited to select models, which means a developer should confirm that the chosen Claude model is supported on the chosen platform before building on the feature.